**One file, two paths**

Inside its environment, the shopping agent in the April 24, 2026 Claude Cookbook example saved notes at `/mnt/memory/shopper-preferences/preferences.md`. When the application listed the same Claude Managed Agents memory store (a container of text files kept between sessions, in public beta) through the API, the `/mnt/memory/shopper-preferences` part, which is the mount directory, was absent. The file's reported path was simply `/preferences.md`, and the printed header read `=== /preferences.md ===`.